`references/output.md` is the file in Anthropic's `k12-lesson-differentiation` skill that holds the hard requirements for every document's content. The skill tells Claude to read it in full first, before any document is built. Only then does Claude read the second file, `references/differentiation-json.md`, and write the JSON baseline for the teacher plan and the three tier documents. Both paths are relative to the folder that contains the skill's SKILL.md.